# Research Only Versus Full Protocol: The Two Modes Compared

Anthropic's anthropics/healthcare repository contains a clinical-trial-protocol skill that drafts preliminary trial protocols for devices or drugs. On invocation, it has Claude display a welcome menu and halt until the user enters 1, 2 or 3. Option 3 exits, and the other two options select a working mode.

| | Research Only | Full Protocol |
|---|---|---|
| Menu option | 1 | 2 |
| Setting | `execution_mode = "research_only"` | `execution_mode = "full_protocol"` |
| Steps | 0-1 | 0-5, in sequence |
| Output | A formatted research summary | The final protocol document |

**Research Only** is limited to two steps. Step 0 follows `references/00-initialize-intervention.md` to collect information about the intervention, and Step 1 follows `references/01-research-protocols.md` for clinical research and FDA guidance. A step that the saved metadata already marks as finished is skipped. The formatted summary comes after these steps.

**Full Protocol** includes everything in Research Only and then generates all protocol sections. Claude guides the user through Steps 0-5 one after another, pauses once Step 4 is done so that the draft protocol can be reviewed, and generates the final document when the user is ready.

Choosing Research Only does not rule out a full protocol. At its end, the skill reports four findings: how many similar trials were found, which regulatory pathway is recommended, how many FDA guidance documents were identified, and which study design is recommended. The user may then exit to review the saved summary or continue with steps 2-5. Continuing switches the setting to `execution_mode = "full_protocol"` and begins at Step 2, since Steps 0 and 1 are complete.